**Q: I've treated conversation history as freely editable for years. Is there a reason to stop doing that in an app on Claude Fable 5.2?**

There is, and it's called preserved thinking. Under preserved thinking, editing earlier turns of a conversation invalidates thinking blocks, the parts of the model's responses that hold its thinking. This matters for Claude Fable 5.2 (`claude-fable-5-2`) because its adaptive thinking is always on and can't be turned off, so you can't sidestep the issue by disabling thinking. Look through your code for any step that modifies a past turn, and assume that such an edit makes thinking blocks invalid. Anthropic's "Preserved thinking" guide explains the behavior.